**`keep-coding-instructions` and Notification matchers in Claude Code 2.0.37**

`keep-coding-instructions` is an option for the frontmatter of output styles in Claude Code, Anthropic's agentic coding tool, and it was added in version 2.0.37. The changelog lists one other item for that release, under hooks: matcher values were added for Notification hook events.